**How many tunnels come back per page?**

A single page of MCP tunnels from the Anthropic Admin API holds at most 20 entries when the caller does not choose a size. Any page size from 1 through 1000 can be requested, and this request asks for the largest:

```
GET /v1/organizations/tunnels?limit=1000
```

The optional query parameter controlling the size is `limit`. It applies to the beta List Tunnels endpoint, which has been deprecated in favor of `/v1/tunnels` on the Claude API and will be removed after its migration window.